A mention at the level of a drug class is not enough to make an adverse event expected. If the Investigator's Brochure, package insert or device labeling ties an adverse event or suspected adverse reaction only to a class of drugs or other medical products, or anticipates it from pharmacological properties or other characteristics, without specifically stating that it occurs with the intervention being investigated, it remains "unexpected". The clinical trial protocol template in Anthropic's anthropics/healthcare repository, used by the clinical-trial-protocol skill, defines the term this way.